**Decision guide: can your organization use Enterprise Frontier Safeguards on Google Cloud's Agent Platform?**

Enterprise Frontier Safeguards (EFS) is in beta on Google Cloud's Agent Platform. Work through these questions before you request access.

**Does your company have a Business Associate Agreement (BAA) with Anthropic?** If so, stop here. EFS is not currently available to your organization on this platform.

**Does the traffic include protected health information (PHI)?** Keep that traffic away from EFS. A BAA with your cloud provider does not change the answer, because the prohibition on PHI holds with or without that agreement.

Note that the two BAA rules work at different levels. An agreement with Anthropic affects whether the whole organization can have EFS on Agent Platform. An agreement with the cloud provider simply fails to lift the PHI restriction on traffic.

**Will you offer EFS to your own customers?** In that case the standard Agent Platform setup is the wrong path. Use the Google Cloud setup steps for platforms.

**Does the workload use batch prediction?** EFS doesn't cover it. Beyond that exclusion, coverage is limited to whichever endpoints and models the setup guide lists.

**Is data retention or data sharing turned on for any Claude model in your projects?** Raise this first when you make contact.

If none of the answers rules you out, ask your Anthropic account team for access and for the setup guide. Organizations that have no account team reach the Anthropic sales team at https://claude.com/contact-sales.